**Q: I put `ant beta:worker poll` as the start command inside each per-session sandbox. A reviewer flagged it. What's wrong?**

The reviewer is right: that is the wrong subcommand for the job. In self-hosted Claude Managed Agents (beta), `ant beta:worker poll` claims work items from the environment's queue. A per-session sandbox exists to serve one session that has already been claimed.

The entrypoint for that sandbox is:

```bash
ant beta:worker run
```

`ant beta:worker run` handles one claimed session and then exits. The two commands work as a pair. `poll` claims the work item and, given `--on-work`, calls your script. The script then starts the sandbox, where `run` serves that single session.